**Would it be safer to put my schema in both `SKILL.md` and a reference file, so Claude can't miss it?**

The skill-development skill in Anthropic's plugin-dev toolkit advises against that. It says information should live in either `SKILL.md` or references files, not both. For detailed information it prefers references files, unless the material is truly core to the skill. Only essential procedural instructions and workflow guidance should remain in `SKILL.md`, while detailed reference material, schemas and examples move to the `references/` directory. The stated reason is that this keeps `SKILL.md` lean and makes information discoverable "without hogging the context window." A schema is named explicitly among the things to move out.